**The `cell` field on routing and actuals tabs**

The `cell` field on the routing and operation actuals tabs is filled by Claude for Manufacturing's data-consolidate skill from the `Machine classes` table, found under `### Machining data` in the `## Plant context` block. In that table, the `Work centers` column lists the work centers in each machine class and the `Cell` column names the cell. A work center that appears in no row is listed in the report with `cell` null. If the table is missing entirely, every `cell` is null and the report says once that the map is missing from the Plant context.